# Code review: a shell script that inventories tunnels

A teammate submitted this script to record every tunnel, archived ones included, through the Claude API's Tunnels API:

```bash
curl "https://api.anthropic.com/v1/tunnels?page=2" \
    -H 'anthropic-version: 2026-10-21' \
    -H "Authorization: Bearer $ANTHROPIC_API_KEY"
```

**Keep: the path.** `GET /v1/tunnels` is the List Tunnels endpoint, part of the API that supersedes the Admin API endpoints at `/v1/organizations/tunnels`. Those older endpoints remain available only during a migration window. Note in a comment that the Tunnels API is a research preview that may change without a deprecation period.

**Keep: the authentication.** The API key travels as a Bearer token in `Authorization`, and `anthropic-version: 2026-10-21` can stay as well.

**Fix: the missing beta header.** Add `anthropic-beta: mcp-tunnels-2026-06-22`, since the Tunnels API requires it. The endpoint also accepts an `anthropic-workspace-id` string, but that header is optional.

**Fix: `page=2`.** The `page` parameter is not a page number. It expects an opaque cursor taken from the `next_page` field of an earlier list response. Omit it on the first call, then feed each returned cursor into the next call and stop at null.

**Fix: archived tunnels.** The stated goal covers them, yet `include_archived` is false by default, so the script would skip them.

The corrected first request:

```bash
curl "https://api.anthropic.com/v1/tunnels?include_archived=true" \
    -H 'anthropic-version: 2026-10-21' \
    -H 'anthropic-beta: mcp-tunnels-2026-06-22' \
    -H "Authorization: Bearer $ANTHROPIC_API_KEY"
```